**Contents of the environment fingerprint**

The environment fingerprint accompanies the baseline (the unmodified run) when hill-climbing a Claude-powered app on an eval. It captures five things: the repo commit, the lockfile hash, any local patches or stubs, disabled tools and the model id. Ahead of every round's run, it is checked again. If anything in it differs, the baseline has to be re-run, since the comparison between old and new scores is broken whichever way the numbers move.